An organization listing plugins in Anthropic's directory can create no more than 10 submissions within any 24-hour window. Because each plugin folder is its own submission, a repository holding 12 plugins can't be fully submitted inside one such window. Withdrawn submissions are still counted, and a draft that was only saved also uses a slot. After the tenth one, the developer portal at claude.ai/directory/manage reports the cap as **Daily submission limit reached**.